Searching MDN's web platform documentation, retrieving its pages, and looking up Browser Compatibility Data from within Claude are the jobs covered by a connector in the Claude marketplace. Its listing describes the search and retrieval as up to date and identifies it as official. The connector appears in the marketplace under the short name MDN, and its listing calls it the "Official MDN Claude Connector."